**Effort changes priced: top-level against per-message**

Effort changes carried very different prompt costs depending on their form in Anthropic's October 2026 test on the Claude Messages API. Each value is the prompt side of one request on a cached 101,000-token conversation, in USD at list prices with the 5-minute cache:

| Model | Top-level change | Per-message change |
| --- | --- | --- |
| Claude Fable 5.1 | $1.02 | $0.025 |
| Claude Opus 5.5 | $0.41 | $0.020 |
| Claude Sonnet 5.5 | $0.20 | $0.010 |

The top-level form rewrote 81,000 tokens, while the per-message form wrote none.